Someone who keeps notes in Evernote and wants Claude to draw on them in conversation can connect the two. Once they are linked, the notes can be searched, edited and organized, and new notes can be created. This connection comes from the Evernote plugin, whose Claude marketplace page at claude.com/marketplace/plugins/evernote summarizes its purpose this way: "Connect Evernote to search, edit, and organize your notes, create new ones, and bring your knowledge into every conversation."